Three kinds of optional text can be attached when creating a Claude Managed Agents agent, each with its own size limit. A summary of what the agent is may run to 2048 characters and belongs in `description`. The prompt that determines how the agent behaves may reach 100K characters and belongs in `system`. Arbitrary labels are limited to 16 pairs, with 64-character keys and 512-character values at most, and `agents.create()` takes them as `metadata`.